To request JSON-schema output from Claude with a plain dict, code written for the 0.x `anthropic` Python SDK passed the dict or TypedDict as `output_format`. In 1.x the same dict must be nested under the `format` key of `output_config`. A call that already has an `output_config` holding something like `effort` gains the `format` key in that same dict. `Order` below stands for a Pydantic model.

```python
# 0.x
client.beta.messages.create(..., output_format={"type": "json_schema", "schema": Order.model_json_schema()})

# 1.x
client.beta.messages.create(..., output_config={"format": {"type": "json_schema", "schema": Order.model_json_schema()}})
```